**How do I get started with Dropbox in Claude? Are there special commands to learn?**

Requests are made in plain language once setup is done. To use the Dropbox plugin for Claude, first install the plugin. Next, complete Dropbox OAuth when prompted, which is the authorization step that connects your Dropbox account, and review the permissions that are requested. After that, you ask Claude for what you want in ordinary sentences. The plugin's listing in the Claude plugin marketplace gives examples such as "Find the Q4 planning deck in Dropbox." and "Create a shared link for the Launch folder."